Priya has just joined a private company as its general counsel. She handles acquisitions, takes the board's minutes and keeps track of subsidiaries, but the company is not listed, and she does not want to sit through setup questions about public-company work.

The corporate-legal plugin in Anthropic's claude-for-legal GitHub repository handles this with its setup interview, a skill named cold-start-interview. She runs it with:

```
/corporate-legal:cold-start-interview
```

The interview is modular. It first identifies which of four practice areas apply: M&A, Board & Secretary, Public Company and Entity Management. It then asks targeted questions for each active module and writes only the relevant sections to the plugin config. For Priya, the active modules would be M&A, Board & Secretary and Entity Management, so her configuration would contain those sections and leave out Public Company.